**Before and after: leaving Amazon Bedrock for Claude Platform on AWS**

A team with a Claude coding agent on Bedrock's `bedrock-runtime` endpoint lists what changes on Claude Platform on AWS, the Anthropic-operated platform.

**Server-side tools.** On Bedrock the agent had tool search and nothing else from this group, reachable on `bedrock-runtime` through InvokeModel but not Converse. Tool search is GA on all five Claude platforms, so it survives the move. Web search and web fetch become available at GA, along with the advisor tool in beta, which only the Claude API shares. Other destinations would have narrowed the gain. Vertex AI lacks web fetch and takes only `web_search_20250305`, without `_20260209` dynamic filtering. Microsoft Foundry has both tools at GA, but its Hosted on Azure deployments take only `web_search_20250305` and `web_fetch_20250910`.

**Workarounds tied to Bedrock.** The code used explicit cache breakpoints because top-level `cache_control`, which requests automatic prompt caching, returns a 400 on `bedrock-runtime`. It also omitted `eager_input_streaming` (fine-grained tool streaming): the field is documented for all Bedrock models, yet older deployments (Opus 4.5/4.6, Sonnet 4.0/4.5, Haiku 4.5) have returned a 400 on it. Both features are GA on Claude Platform on AWS.

**Agents.** Managed Agents is beta on both, but Bedrock's edition has a different SDK client and fewer features, so the client code changes. Self-hosted sandboxes, which Bedrock lacks, arrive in beta. Vertex AI and Foundry have neither feature.

**New restrictions on those sandboxes.** The worker signs in with IAM/SigV4 or an AWS-Console API key plus `AnthropicSelfHostedEnvironmentAccess`, because Console environment keys don't work there. Self-hosted sessions cannot attach memory stores. Among the work endpoints, only the list call `GET /v1/environments/{id}/work` is unsupported.